**Q: I assume I have to list `agent-memory-2026-07-22` under `betas` myself on every `anthropic_beta_memory_store`, or the beta header won't carry it?**

No. In the Anthropic Terraform provider, the `anthropic_beta_memory_store` resource, which manages a container for agent memories, always sends `agent-memory-2026-07-22` in the `anthropic-beta` header. The optional `betas` argument is a list of strings for extra values, sent in addition to that one and to the provider's own `betas`.

Changing only this list updates the resource in place. If the API stops accepting one of the values, correct the list and then run:

```shell
terraform apply -refresh=false
```